**Decision Guide: Does DirectBooker Fit the Trip?**

DirectBooker is a plugin for Claude that finds hotels and has the traveler book them direct. Four questions help match a trip against what DirectBooker says in its Claude marketplace listing.

**How soon is the stay?** The listing covers both ends of the calendar. It describes uses running "from a last-minute airport room tonight to a resort or wellness retreat booked weeks ahead," so DirectBooker presents the plugin for short notice and for longer planning alike.

**What kind of hotel is wanted?** DirectBooker says it helps find rates at independent and boutique hotels, and also at hotels from all major brands worldwide. Best Western, Choice, Hilton, Hyatt, Marriott and Radisson are the brands it names, in a list that it leaves open.

**Does the traveler hold points or status?** A booking that starts in DirectBooker is made directly with the hotel, on its official website. By DirectBooker's account, this gives the traveler the direct rate and preserves their points, their elite status and benefits, and their exclusive member offers.

**Are member prices or packages of interest?** The listing says the plugin unlocks member prices and special packages, and that these are available only to people who book directly with the hotel. DirectBooker also promotes direct booking more generally as offering better rates and better service, which is its own pitch for the plugin.